The `requests` array given to `client.messages.batches.create()` in Anthropic's TypeScript SDK lists the requests of a batch for Claude's Message Batches API. Every entry has two fields. `custom_id` is a string that the caller picks, and it reappears on the matching result as `result.custom_id`. `params` contains the Messages API parameters: `model`, `max_tokens` and `messages`.

```typescript
import Anthropic from "@anthropic-ai/sdk";

const client = new Anthropic();

const messageBatch = await client.messages.batches.create({
  requests: [
    {
      custom_id: "request-1",
      params: {
        model: "claude-opus-5-6",
        max_tokens: 16000,
        messages: [{ role: "user", content: "Describe how tides form" }],
      },
    },
  ],
});
```